**Where does an Agent Skill actually execute when called through the Claude Messages API?** *I pictured it as text that gets merged into the prompt.*

That picture leaves out the runtime. Agent Skills run in the code execution environment, and the code execution tool is what connects them to the Messages API. Two requirements follow for any request that uses Skills.

First, the request's `tools` array must contain the code execution tool. In Python that entry looks like this:

```python
tools=[{"type": "code_execution_20250825", "name": "code_execution"}]
```

Second, the model has to be one that the code execution tool's API support section lists. Both rules apply equally to Anthropic's pre-built Skills and to custom Skills you upload.